The volunteer behind a sailing club's race-day helper wants to show members the raw notice that Claude read, beside Claude's summary. In this turn Claude directly called `web_fetch`, a tool that the Claude API runs, together with the club's own `tide_table` function. After the `tool_result` was returned, the volunteer needs to know where the page text lives.

It is in the first content block of the continuation response:

```json
{
  "type": "web_fetch_tool_result",
  "tool_use_id": "srvtoolu_01HxbWnMRmbWyMfUtJKC45rA",
  "content": {
    "type": "web_fetch_result",
    "url": "https://example.com/article",
    "content": {
      "type": "document",
      "source": {
        "type": "text",
        "media_type": "text/plain",
        "data": "Full text content of the article..."
      }
    }
  }
}
```

The `web_fetch_result` gives the `url` and a `document`; in this example a `text` source holds the notice in `data`. Claude's newly written text follows that block, and the response has a fresh `stop_reason`, such as `end_turn`.